**Code review: choosing a Claude Code permission mode for CI**

The pull request adds this step:

```bash
claude -p "run the test suite" --permission-mode manual
```

**Comment 1: the value is valid, but the mode doesn't fit.** The Claude Code CLI treats `manual` as another name for the `default` permission mode, both in `claude --permission-mode manual` and in `"defaultMode": "manual"`. That mode is built around asking a person before most shell commands and edits. The mode meant for locked-down CI and scripts is `dontAsk`:

```bash
claude -p "run the test suite" --permission-mode dontAsk --allowedTools "Bash(npm test)" "Read"
```

**Comment 2: what `dontAsk` permits.** It runs file reads inside the working directories and tools that were pre-approved. Calls that would prompt are denied. Check which mods are installed, because an installed mod can still approve some of those calls. Cloud sessions ignore `dontAsk` when it comes from settings files.

**Comment 3: handle specific tools with rules.** Permission rules sit on top of the mode and are the way to pre-approve or block individual tools. If the job later writes files, remember that each mode applies its own rule to writes to protected paths.

**Comment 4: look for ask rules.** No permission mode, `bypassPermissions` included, auto-approves a tool that an explicit ask rule matches. There are exceptions, such as a bare `Bash` ask rule whose prompt is replaced by sandbox auto-allow. Connector tools that the organization set to `ask` aren't auto-approved either, in sessions where that setting reaches Claude Code. Switching modes won't clear those calls, although a `PermissionRequest` hook or a mod can approve some of the actions that modes leave unapproved.